**Our sessions will run for dozens of turns with Claude's orchestration mode left on. How do we keep one overambitious plan from eating the whole quota?**

Add budget enforcement to your harness. Orchestration mode lets the model call the Workflow tool, which launches parallel subagents, without asking first, and each fan-out multiplies token usage. The Python example limits how many subtasks one Workflow call may queue through `MAX_TOTAL_SUBTASKS`, but that limit applies to each call separately. A harness meant for real workloads typically keeps a running total of subagents launched across the entire session and refuses to go past a hard cap. Because the count spans every Workflow call, a runaway plan stops at the cap before it can exhaust your quota.